**`office_agents` alone is ambiguous**

`office_agents` on its own, as the `product_surface` of a Compliance API local session (a Claude Enterprise session on a user's machine), says that the app was not recorded. The session came either from Claude for Microsoft 365 or from one of the Claude add-ins for Google Docs, Google Sheets, and Google Slides. No other part of the response tells them apart, so do not assume Claude for Microsoft 365.